**Do the payloads that Claude for Manufacturing skills hand to each other allow plain numbers, like a quantity of 40?**

Not where the unit could vary. The handoff contracts in the Claude for Manufacturing plugin, kept in the GitHub repository anthropics/claude-plugins-official, define the shape that one skill emits and another consumes, and one of their shared rules is that every quantity carries its unit. A count travels with its unit of measure, and an amount of money travels with its currency code. The contracts README gives the reason in one line: "A total computed across two units is not a total." A bare 40 could be summed with a figure measured differently, so the contract does not hold it without its unit.